**We evaluate Claude on a widely used public benchmark, so I assume the answer key is trustworthy. Do I still need to check it?**

Yes. Popularity doesn't guarantee a clean key: widely used benchmarks routinely carry meaningful label error. The ground-truth labels are the expected answers that outputs are scored against, and wrong ones put a cap on the accuracy you can measure, for reasons that have nothing to do with the model. A correct response to a mislabelled case is counted as a miss. To verify, sample ten cases and re-derive the expected answers independently, working them out yourself, then compare your results with the stored labels.